A chief technology officer at a furniture marketplace likes the idea of autonomous coding agents but worries about losing control over what they touch. She asks who sets the limits: the vendor, the agents or her own team. For Cosmos by Harness, a software factory platform whose agents are powered by Claude, the Claude Marketplace listing assigns that role to the customer under the heading "Human in the loop". Three decisions are the customer's. The first is what agents may change. The second is which checks must pass. The third is where a person approves. Adopting Cosmos by Harness would mean her team makes those three choices, and the agents bring in her engineers only at the checkpoints the team has set.